No more than 5-10 top results survive each step when a clinical trial protocol is researched and drafted, and anything ranked lower is dropped. Raw MCP query results are thrown away once analyzed, and FDA guidance is cut down from full text to excerpts and citations. What stays includes key facts and identifiers like NCT numbers and endpoint types, plus rationales of 2-3 sentences. The clinical-trial-protocol-skill in the anthropics/life-sciences repository describes this aggressive summarization as its Data Minimization Strategy.